A single customer can put a whole platform at risk of enforcement when that platform sends Claude API traffic with no per-customer profile. The cause is twofold: Anthropic's automated safety classifiers run over API traffic, and every customer's requests come in under the platform's one organization. An enforcement action triggered by one customer can therefore cover all of it. In this arrangement, without user profiles, the only thing that might distinguish customers is a free-text field, `metadata.user_id`.